Mid-sprint, developer Kofi mentions Claude in his team's Slack channel to summarize a thread and gets an apology of sorts in place of an answer. It worked an hour ago, and he is about to message the admin asking what changed.

The reply reads:

> Couldn't check this channel just now. Please try again in a moment.

Claude Tag, the product that runs Claude in Slack, checks a channel for guests before replying. This message means the check couldn't finish: either the guest-policy lookup or the Slack membership check briefly failed. Claude declined the reply rather than risk posting where a guest might see it.

It isn't a configuration error, so Kofi simply mentions Claude again, and the retry usually clears it. If the same channel hits the message repeatedly, the membership check may be failing on an unusually large channel, which is worth raising with an admin.